Playbook questions about an area a lawyer doesn't practice are left out of the IP onboarding interview, and running every part is tied to the user choosing "all" as the practice mix. The selected areas themselves are saved under `## IP practice profile`. Claude gets these calibration instructions from `cold-start-interview`, the skill that writes the practice profile for the ip-legal plugin in Anthropic's claude-for-legal repository.